Two engineers at a sheet-music publisher disagree about what their catalog-tagging commands put on the wire. One reasons from the flags typed, the other from the environment variables set, and neither has looked at a real request.

The `ant` CLI for Claude Platform settles it with `--debug`, which prints the exact HTTP request and response to stderr, so the headers shown are the headers sent:

```bash
ant --debug beta:agents list
```

```text
GET /v1/agents HTTP/1.1
Host: api.anthropic.com
Anthropic-Beta: managed-agents-2026-04-01
Anthropic-Version: 2026-10-21
Authorization: Bearer <REDACTED>
...
```

Reading the command line alone would miss `Anthropic-Beta`, which the CLI adds automatically for beta resources such as agents. The API key in `Authorization` is redacted. The same flag is how to check headers added through the `ANTHROPIC_CUSTOM_HEADERS` environment variable, which requires the latest version of `ant`.